**I'm matching on the text of `message` to work out why a plugin call failed. Is there a better field?**

Often there is. Errors from the Claude Enterprise Plugins API use the standard Claude API shape. When one status has several causes that you would handle differently, the body also carries `error.details.error_code`, plus `error.details.plugin_id` or `error.details.plugin_version_id` when the cause involves one:

```json
{
  "type": "error",
  "error": {
    "type": "invalid_request_error",
    "message": "...",
    "details": {
      "error_code": "plugin_name_taken",
      "plugin_id": "plugin_01Hq3vX8kZcN2mB7pR4tY9wL"
    }
  },
  "request_id": "req_018EeWyXxfu5pfWkrYcMdjWG"
}
```

Branch on `error_code` when it is present, and fall back to the status when it isn't. Log `request_id` as well, because that is the value to quote when you contact support.